SCRIPTS and REPORT SPEC are two of the named paths in `ci-review`, the Claude Security plugin skill that its GitHub Action runs. SCRIPTS is the helper scripts directory, and REPORT SPEC is the file that the skill references for the report's Coverage section. The skill lists them as links:

```markdown
- [SCRIPTS (helper scripts directory)](${CLAUDE_PLUGIN_ROOT}/scripts)
- [REPORT SPEC (the report's Coverage section)](${CLAUDE_PLUGIN_ROOT}/skills/claude-security/specs/report-spec.md)
```

Both paths are substituted at invocation and are to be used verbatim.